A zero data retention (ZDR) requirement does not rule out getting the first fragment of a large tool parameter from Claude sooner. Lower latency of this kind comes from skipping the API's buffering and validation of tool input, which means the client may receive partial or invalid JSON and should guard its parse. The model choice matters for ZDR, because Covered Models are under restrictions. Subject to that exception, the ZDR-eligible feature providing this behavior on `/v1/messages` is fine-grained tool streaming.